**What's the short list of best practices for running Claude in GitHub Actions?**

The FAQ of the Claude Code GitHub Action (anthropics/claude-code-action), which lets Claude answer questions and implement code changes on pull requests and issues, gives six:

1. Always specify permissions explicitly in your workflow file.
2. Keep API keys in GitHub Secrets, never hardcoded.
3. Be specific with tool permissions, enabling only what is necessary through the `claude_args` input.
4. Test in a separate branch before using the action on important PRs.
5. Monitor Claude's token usage so that you don't hit API limits.
6. Review Claude's changes carefully before merging.